A developer maintains a warehouse inventory service written in Go. She wants Claude to answer staff questions such as "how many blue pallets are left?" by calling her own stock lookup functions, and she is deciding which Anthropic library to build on. A colleague has suggested the Agent SDK.

For a Go codebase, the library that fits is the Anthropic Go SDK. It supports the Claude API, and it supports tool use, meaning Claude calling functions the developer supplies, through `BetaToolRunner`. That tool use support is in beta. The Agent SDK is not yet available for Go, so her colleague's suggestion cannot be followed in this language.

She therefore plans the service around the Go SDK, using `BetaToolRunner` for the stock lookup tools. The SDK is added to her project with one command:

```bash
go get github.com/anthropics/anthropic-sdk-go/v2
```